The k12-check-for-understanding skill, part of Anthropic's k12-teacher-skills repository, limits sentence length in the formative math checks Claude writes. Its checklist requires every student-facing sentence to sit inside its grade band: about 8 words for K–2, about 12 words with at most one subordinate clause for grades 3–5, and about 15 words for grades 6–8. The count is taken on the written stems (question text) and answer choices.